AWS Agents for DevSecOps, a plugin for Claude Code, covers four kinds of work. It investigates incidents, reviews code and executes UAT (user acceptance testing) for release readiness, scans code for vulnerabilities, and runs penetration tests. AWS Ops Agent and AWS Security Agent are the two agents that carry out these tasks.